**Q: I'm new to this. I wrote a script that produces auth headers for our telemetry backend. Where do I tell Claude Code about it?**

Add the `otelHeadersHelper` key to `.claude/settings.json`. Its value is either the absolute path of an executable file or a shell command line with arguments:

```json
{
  "otelHeadersHelper": "/path/to/generate-otel-headers.sh"
}
```

On Windows, a path that contains spaces must be quoted inside the JSON value. Claude Code runs the helper to generate the headers for its OpenTelemetry export, and the script must print valid JSON with string key-value pairs. Check your protocol too: the helper applies only to `http/protobuf` and `http/json`, while `grpc` uses only static headers such as `OTEL_EXPORTER_OTLP_HEADERS`.